Claude Tag Bundle credentials let Claude call outside services from Slack. Managing them through the Claude Tag API (beta, Claude Enterprise only) has three requirements on top of that API's general prerequisites:

- **Scopes:** the Enterprise Admin API key in `ANTHROPIC_API_KEY` needs `read:claude_tag` for reading and `write:claude_tag` for changes.
- **Bundle ID:** find the Bundle to get its `capp_` ID.
- **Attachment:** attach the Bundle to every Slack channel or workspace where Claude should use the credentials.